**`task_budget` sets a pace, not a wall**

`task_budget`, a beta Messages API setting that needs the `task-budgets-2026-03-13` header, is a soft hint about how many tokens an agentic loop should use. A supported model such as Claude Opus 5.6 might occasionally go past it while in the middle of an action that would be more disruptive to interrupt than to complete. Applications that need a hard cap on cost or latency combine two values: `task_budget` as the target Claude paces against, and a reasonable `max_tokens` as the absolute ceiling that prevents runaway generation.